**The proxy's log as proof of the token exchange**

The proxy's log on a Claude Enterprise MCP tunnel confirms whether the OAuth token exchange is passing through the tunnel. Watch it while someone signs in. Two things should be visible: the token request arriving, and the authorization server answering it. Use this check after routing the authorization server through the tunnel and setting **Token endpoint** to the route's tunnel hostname.